`installed_plugins.unreadable.<date>.<hash>.kept` is the file whose path Claude Code gives in the note `installed_plugins.json could not be read and was rebuilt`. Open it to see what the old `installed_plugins.json` recorded, then reinstall any plugins you're missing. Claude Code never reads this file back, so it restores nothing by being there. It ages out on the schedule set by the `cleanupPeriodDays` setting.